**Saving verifier calls once a vote is settled**

Running all 5 verifiers on a competition proof is unnecessary when the result is already fixed. Confirmation at 4 HOLDS saves the 5th call, and refutation at 2 HOLE FOUND stops the vote, with the skill noting that this saves the remaining 3 calls. For a vote still open after 3 verifiers, one additional agent is launched at 3 HOLDS + 0 HOLE, and two additional agents at 2 HOLDS + 1 HOLE. Anthropic's math-olympiad skill calls this stopping rule the "pigeonhole early exit".